Mid-incident is the wrong time to ask a workspace admin for new tool access. During a live incident, the `incident-init` skill, which runs in Slack incident channels, names the data it lacks and explains how someone present can paste it. The lasting remedy for a tool the team repeatedly needs is an admin adding an agent connector, a credential Claude itself holds. According to the claude-tag-oncall README, that request belongs in the monitoring channel, where a team's alerts land, during the `oncall-init` setup skill, when nobody is under pressure.